A chief operating officer at a mid-sized investment firm is deciding which teams would benefit from a new Claude plugin. His people review incoming opportunities, investigate the promising ones, write them up for approval, and then watch the companies the firm owns. He wants to know how much of that cycle one tool addresses.

The Private Equity plugin, listed in the Claude marketplace on claude.com, names four jobs: screen deals, run due diligence, build IC memos, and track portfolio performance for private equity workflows. An IC memo is the document an investment committee reads when approving a deal.

Each job has a matching tool in the plugin. The deal-screening skill handles inbound deals, `/dd-checklist` generates a due diligence checklist, `/ic-memo` drafts the committee memo, and `/portfolio` reviews portfolio company performance.